`write:members` gives an Admin API key reach over senior members of a Claude Enterprise organization when it calls the beta endpoint `POST /v1/organizations/users/{user_id}/sign_out`. Owners, members with the `membership_admin` role, and members whose custom roles include the permission to manage owners can all be signed out; only the organization's primary owner is excluded. The key keeps working after its creator changes role or leaves the organization. Owners and the primary owner can sign out the same people with the **Sign out everywhere** action on the Members page.